**Config says a system is on UTC, the data looks like local time. Which does Claude for Manufacturing go with?**

Neither. The plugin's shared file `absent-is-not-zero.md` tells its skills that when the declared time configuration and the observed data disagree, they should report the disagreement. The instruction is short: "Do not pick." So a skill following it would tell you that the setting and the timestamps conflict, instead of quietly trusting one of them and carrying on. The file's reason is that a real clock skew, a system clock that is actually off, is a finding worth surfacing to the plant's IT. Choosing one side silently would bury that finding inside an answer that looks settled.